**Our CI job runs `ant` commands meant for Claude Platform on AWS. If the workspace secret goes missing, the job will just crash, won't it?**

Don't count on that. A missing workspace ID doesn't make the `ant` CLI throw, so a clean run doesn't show that the setup is correct. Add a step that checks it:

```
ant auth status
```

`ant` has no client to construct, so the environment decides the routing. With both `AWS_REGION` and `ANTHROPIC_AWS_WORKSPACE_ID` set, its commands go to Claude Platform on AWS, the Anthropic-operated service reached through AWS infrastructure. One command is excluded: `ant beta:worker` isn't routed there by those two variables.